`role_assignment_granted` and `role_assignment_revoked` are the Compliance API Activity Feed events under which plugin shares appear for a Claude Enterprise organization. A share is a member giving others access to their own plugin. Giving a share in claude.ai appears as `role_assignment_granted`, and withdrawing one appears as `role_assignment_revoked`. The Plugins API exposes shares as read-only, through `GET /v1/organizations/plugins/{plugin_id}/shares`.